In the Claude web fetch tool definition, `use_cache` defaults to `true`, meaning that a fetch may return cached content. The parameter exists on `web_fetch_20260309` and later versions. Two situations justify setting it to `false`: a user has explicitly requested fresh content, or the page being fetched changes rapidly. Everywhere else the default should stay, because a fetch that bypasses the cache has higher latency. Deployments of Microsoft Foundry hosted on Azure do not support cache bypass.